**Designing tables for a family-history writer**

A genealogy app turns records into long family narratives. While sketching the database, the developer plans a single column per narrative, holding the ID of the last response, on the assumption that the server remembers everything else.

That is too little when Resumable Messages (beta) runs on a Claude API message thread. The work is split: the thread stores the complete blocks, meaning the content blocks that Claude finished, and the application keeps the resumption token that continues a paused turn.

The two also have different lifetimes. A thread's server storage expires long before the token does, so a valid token can outlive the content it depends on. The schema therefore needs room for the token, the conversation and the complete blocks. Requests on such a thread all send the `message-threads-2026-08-12` and `resumption-2026-10-08` beta headers.